Halfway through a month-long promotion for a regional coffee roaster, Dana, a freelance media buyer, needs to move spending between two Spotify campaigns, narrow who hears the ads, and send her client the results so far. She would like to do this from Claude while keeping the final say over anything that touches the client's money.

Markifact's Spotify Ads MCP, offered through the Spotify Ads by Markifact plugin in the Claude marketplace, covers these jobs according to its listing. The listing says it manages budgets, targeting and audiences and pulls reports, which corresponds to Dana's spending shift, her narrower reach and her client update. For the budget and targeting edits, the listing's condition applies: every change waits for the user's approval. Dana would therefore approve the new budget split and the revised audience before either one took effect.